A capture-the-flag training platform wants realistic regression tests. The developer exports saved hint conversations from production and replays them against Claude Mythos 5.2 using a separate account that a contractor set up. The continued hints seem to ignore the reasoning from earlier turns.

The account is the cause. The stored conversations include `thinking` blocks, and the API drops Claude Mythos 5.2 thinking blocks that a different account produced. The replayed sessions therefore run without that earlier reasoning, which makes them a poor match for production.

Each stored conversation should be replayed through the account that produced it, or through an account linked to that one. If the platform's archive mixes conversations from several accounts, recording the originating account with each conversation lets the test harness send it through the right one.